**Glossary: terms for multi-turn prompt caching in the Claude Messages API**

**Cache breakpoint.** A `"cache_control": {"type": "ephemeral"}` field placed on a content block. With explicit breakpoints, the developer chooses which blocks carry it.

**Segment.** The stretch of a prompt that ends at a breakpoint and begins after the previous one.

**Invalidation.** The loss of a cached segment because content changed. It travels in one direction only. A change at a breakpoint invalidates that segment and all later ones, and segments that come earlier in the prompt remain valid.

**Incremental caching.** A way of caching a chat as it grows. On each turn, the final block of the final message receives the marker, and blocks marked on earlier turns are sent without one. An unmarked older block isn't lost: a request that comes within 5 minutes still reads it from the cache and refreshes its lifetime.

**Longest cached sequence.** What the system looks up for a follow-up message. It finds the longest run of blocks cached earlier and uses it automatically, so an ongoing conversation keeps its context without the same information being processed repeatedly.

**Eviction.** Removal of an entry from the cache. With the default 5-minute lifetime, a system message that goes unused for more than 5 minutes can be evicted. If the system message still carries `cache_control`, the next request adds it back.

**`input_tokens`.** The usage field for tokens that follow the final breakpoint. When that breakpoint is on the final user message, as in a layout that marks tools, instructions, documents and conversation, almost nothing follows it. The value is then near 0 on the first request and on subsequent ones.